**Q: Once a plan is extracted, how do I tell whether it came from the reply text or from a file write?**

Read the second item of the returned tuple. The Python plan-extraction helpers in the Claude Cookbook chief of staff notebook (September 2025), written for Claude Agent SDK plan mode (`permission_mode="plan"`), each return `(plan_text, source_description)`. The description is a label for the plan's origin:

- "message stream": a `<plan>` block in the streamed text
- "full message content (fallback)": untagged streamed text
- "Write tool capture": a `<plan>` block in a Write tool call
- "Write tool capture (no XML tags)": untagged Write content

Plans read from `~/.claude/plans` are labeled "Claude plan file" with the filename in parentheses. When a helper finds nothing, both items are `None`.

```python
plan, source = extract_plan_from_messages(plan_content)
```